**Worked Example: A PDF Form and the Nutrient PDF Editor Plugin**

Suppose a user has a PDF registration form on their machine and wants to check its wording and complete it in a chat with Claude. Nutrient PDF Editor, a plugin in the Claude marketplace, lists form filling among its uses, alongside viewing, annotating, highlighting, redacting and reviewing PDFs directly from Claude. The task divides into three parts.

**Understanding the document.** The plugin has five tools for searching and reading a PDF: `search_exact_text`, `read_document_information`, `read_page_info`, `get_page_image` and `read_text`. Going by the names, finding a particular phrase on the registration form matches `search_exact_text`, reading its instructions matches `read_text`, and obtaining an image of a page matches `get_page_image`. The remaining two refer to information about the whole document and about a page.

**Completing the fields.** Two tools are devoted to PDF forms. One is `read_form_fields`, which is named for reading the fields that a form contains. The other is `update_form_field_values`, which is named for changing the values in those fields, such as the name and date that this user wants entered.

**Saving the result.** The plugin's marketplace listing says that every edit saves straight back to the file on the user's machine and that the user does not have to leave the chat. By that description, the values entered in the registration form end up in the original local PDF.